A weekly digest tells an organization's admins which files were used in Claude. It is built from the Compliance API Activity Feed, a record of activities. One week the name column turned blank, and re-running last quarter's digest produced blanks too.

This is intended behavior. Since September 24, 2026, the Activity Feed no longer returns file names, project document names, or artifact titles. The `filename` and `title` fields on file, project document, and artifact activities are always empty or omitted. That includes activities recorded before the change, which explains the blank historical report.

Names can still be found through a separate step. Take the ID on the activity and look up the name or title with a Compliance Access Key that has the `read:compliance_user_data` scope. The digest should also tolerate both forms of absence: an empty field and a missing one.